**Specialists for a repair-shop assistant**

Mechanics describe a fault to a garage's diagnostic app, which must consult an electrical expert with wiring lookup tools and a transmission expert with different instructions. When the electrical expert reports a suspect relay, the app needs to ask it further questions.

Delegating to subagents in Claude Managed Agents (beta) fits both needs: following up after a report, and using specialists that you list, each with its own system prompt and tools. Create the specialists as agents, then list them in `subagents.predefined_agents` within the main agent's `multiagent` block. Every subagent works in its own session thread, which you can list and stream, so the app can display each expert's progress.

Delegation is one level deep, so the electrical expert cannot delegate onward to a battery expert. A session also allows at most 25 child threads at a time, idle ones included.